To get dark mode in the Claude app, or to go back to light mode, start from the lower left corner of the screen once you are logged in. Clicking your initials or name there leads to Settings. Go to Appearance, or to General if you have the older Settings layout, and find the control labeled Theme. Selecting Dark or Light beside it makes the switch, and System is the third choice.